"Who gets this one?" is the single question behind a ski resort operator's staff portal, which lists the Claude extensions in use. Some were published by the company, and others were made by individual lift mechanics and instructors. The developer wants one lookup for both kinds.

The Plugins API for Claude Enterprise organizations needs two lookups, chosen by the plugin's owner. A member-owned plugin has shares, the audiences its owner gave it to, read with `GET /v1/organizations/plugins/{plugin_id}/shares`. An organization-owned plugin has installation settings instead, read with `GET /v1/organizations/plugins/{plugin_id}/installation_settings`.

Calling the wrong endpoint fails in both directions. The shares endpoint returns `404` for an organization-owned plugin, and the installation settings endpoints return `404` for a member-owned one. The portal should branch on ownership before it makes a request. Both reads use an Enterprise Admin API key with the `read:plugins` scope.